Summarize first, rank second: that order describes one way to explore a corpus of legal documents with Claude. Take a set of contracts and a question about them. Claude begins by condensing each contract into a concise summary, and it then judges the relevance of each summary to the question, so the ranking operates on summaries. This advanced form of retrieval-augmented generation (RAG) is known as summary indexed documents.